When a token is saved in `auth.json` and another one is supplied through the environment, the QuickDesign CLI uses the one from the environment. The variable that carries this precedence over the login file is `QUICKDESIGN_TOKEN`. Sending requests somewhere other than the default API address, `https://app.quickdesign.io`, is handled by a separate override named `QUICKDESIGN_BASE_URL`. Both variables are documented in the README of `@quickdesign/cli`, QuickDesign's command-line interface.